**Where in the Claude Console is Workload Identity Federation configured? And is clicking the only option?**

Go to the Workload identity page at `platform.claude.com/keys/workload-identity` and select **Connect workload**; setup requires the admin role in your Anthropic organization. That wizard is a single guided flow that produces all three resources federation depends on: the federation issuer (your registered OIDC identity provider), the service account (the non-human identity that the workload acts as), and the federation rule that binds the two. It finishes by verifying the connection end to end. Clicking is not the only route, because the Admin API can manage the same resources programmatically.